Parsing what a Claude Enterprise custom role grants means handling several resource shapes. A grant can target product features of the organization, a single connector tool, a connector OAuth scope, one whole connector, or all connectors. Product-feature grants identify the organization:

```json
{
  "type": "organization",
  "organization_id": "12345678-1234-5678-1234-567812345678"
}
```

Tool grants use the type `connector_tool` with `connector_id` and `tool_name`, for instance `search_tickets` paired with the action `use`. In Admin API responses, each such object sits in the `resource` field beside an `action`, inside a row of type `rbac_role_permission`.